**curl commands for the `webhook.ts` channel**

Three curl commands exercise `webhook.ts`, the sample Claude Code channel (MCP event server) with permission relay, while the session is in manual mode. The first streams outbound messages, the second sends text to Claude, and the third approves a prompt using its ID. Once approved, the local dialog closes, the `reply` tool runs, and Claude's answer shows up in the stream. Channels are in research preview; Team and Enterprise organizations must enable them.

```bash
curl -N localhost:8788/events
curl -d "list the files in this directory" -H "X-Sender: dev" localhost:8788
curl -d "yes <id>" -H "X-Sender: dev" localhost:8788
```